**A conversation about recovering from a crash in a Managed Agents client**

*Two engineers are looking at a Claude Managed Agents client that runs custom tools, the tools an application executes on the agent's behalf. It restarted while a session was paused.*

**Priya:** The process is back. How does it learn which calls are still waiting?

**Tomas:** Find the latest `session.status_idle` event and read `stop_reason.event_ids`. Those are the calls to answer. If we adopt async tools, a waiting call might not appear there.

**Priya:** One of them shows `evaluated_permission` as `ask`, but I approved it before the crash.

**Tomas:** An approved call keeps showing `ask`. Search the session's events for our `user.tool_confirmation`. If it's there, the only thing left to send is the `user.custom_tool_result`.

**Priya:** I see a confirmation in `events.list()`. Is that sufficient?

**Tomas:** Only if it has a `processed_at`. Without one, don't count it.

**Priya:** Another call already has a result, and our logs say we never sent it.

**Tomas:** Then it closed before we ran it, so skip it. Do the same for a call whose thread has terminated.

**Priya:** Could the SDK do this work?

**Tomas:** In Python, TypeScript and Go, the session tool runner can run the calls. It reconnects, retries its sends, serves subagents, and passes over denied and closed calls. Our own event loop would still allow or deny each `ask`. The runner is the recommended choice for a client that real users depend on when no call needs approval, and ours do need it, so we keep our own loop and these checks.